**Q: Code review flagged my PR because it templates the elapsed seconds into `system` on each Claude API call. What should it do instead?**

Your reviewer is right: the `system` prompt is never rewritten to carry an elapsed-time clock. Leave it fixed, and append the clock as a new message placed after the newest user message. Where the model accepts a mid-conversation system message, meaning a system message that sits within the conversation, use that form. Not every model accepts one, so check yours.

Showing Claude the elapsed time, and telling it that time matters, is meant for work where wall-clock time is important. Anthropic's published runs finished sooner and cost less per task at a small cost in score, so validate the change on your eval.